When a workload's JWT is refused by Workload Identity Federation (WIF), the `401 Authentication failed` response gives no cause, so the reason has to be looked up elsewhere. A `sub` claim that fails the rule's `subject_prefix` is logged as `match_subject_prefix`. A request that names no workspace against a rule spanning several is logged as `workspace_id_required`. Reasons like these appear on the entry for that attempt in the Claude Console's authentication history, at https://platform.claude.com/keys/workload-identity?tab=history.